An Enterprise Frontier Safeguards (EFS) approval check, made by reading `programs.efs` on a customer's user profile, has three results that need troubleshooting. A status that stays `pending` points to the fix for a mark under the zero data retention (ZDR) terms. A `programs.efs` of `null` (`None` in Python and Rust, `nil` in Ruby, `Optional.empty()` in Java) points to the fix for a customer with no status. A feature that stays `inactive` has its own fix. C# and Go name the field `Programs.Efs`.